An IT administrator at a consulting firm reads logs from an AI application connected to several servers. To tell which one answered a given call, and in which version, she has been matching timestamps by eye.

The reply itself can tell her. In the Model Context Protocol (MCP), version 2026-07-28, this example result of `tools/call` (the method that executes a tool) has the server identify itself in the result's `_meta`, under the key `io.modelcontextprotocol/serverInfo`:

```json
{
  "jsonrpc": "2.0",
  "id": 1,
  "result": {
    "resultType": "complete",
    "content": [
      {
        "type": "text",
        "text": "{\"flights\":[{\"flightNumber\":\"EX101\",\"priceUsd\":640}]}"
      }
    ],
    "structuredContent": {
      "flights": [{ "flightNumber": "EX101", "priceUsd": 640 }]
    },
    "_meta": {
      "io.modelcontextprotocol/serverInfo": {
        "name": "travel-server",
        "version": "1.0.0"
      }
    }
  }
}
```

Here `_meta` sits beside `resultType`, `content` and `structuredContent`, and it names `travel-server` at version `1.0.0`. Where a logged result includes that key, she can read the MCP server's name and version from it.